An operations analyst called Ravi is designing a spreadsheet export of his organization's webhook endpoints and needs to know which columns the Claude API can fill. The beta call `GET /v1/organizations/webhooks`, sent with `anthropic-beta: webhooks-2026-10-07`, returns `BetaOrganizationWebhookEndpoint` objects with nine fields.

`id` identifies the endpoint. `created_at` and `updated_at` are RFC 3339 timestamps, such as `2019-12-27T18:11:19.117Z`, for creation and last change. `name` is a short label, and `description` holds notes. `url` is the HTTPS address that deliveries go to. `state` says whether deliveries are sent, `disabled_reason` explains an automatic disabling by Anthropic, and `enabled_events` lists the event types delivered.

One detail affects his report of unlabelled endpoints. When nobody supplied a `name` or `description`, the field comes back as an empty string, so his filter should compare against `""`.